A developer at a property management company has zipped a folder of tenant-notice procedures for an agent to follow. Since it is a file upload, she reaches for the Files API out of habit and expects to point her agent at the result.

That is the wrong destination for this bundle. The folder, a `SKILL.md` file plus supporting files, is a custom skill for Claude Managed Agents (beta). Skill bundles upload directly to the Skills API and do not pass through the Files API. The Skills API call creates the skill and returns the `skill_*` ID that an agent's `skills` array references.

In the Python SDK, the upload goes through `client.skills`:

```python
import anthropic
from anthropic.lib import files_from_dir

client = anthropic.Anthropic()

skill = client.skills.create(
    files=files_from_dir("example_skill"),
)
```